Microsoft Foundry deployments of Claude set the speed themselves, and fast mode has its own model IDs ending in `-fast`, such as `claude-opus-5-5-fast`. Requests to a fast mode deployment leave out `speed`. To fall back from fast mode to standard speed on Claude in Microsoft Foundry, retry on a deployment of the standard model, for example a `claude-opus-5-5` deployment.